**One error vocabulary for a Python backend and a TypeScript service**

A team calling the Claude API from both Python and TypeScript learns a single set of names. Any status of 500 or higher arrives as `InternalServerError`, while a network failure arrives as `APIConnectionError`. Among the 4xx responses, 429 becomes `RateLimitError`, 422 becomes `UnprocessableEntityError`, 404 becomes `NotFoundError`, 403 becomes `PermissionDeniedError`, 401 becomes `AuthenticationError` and 400 becomes `BadRequestError`. Only the prefix changes between the two Anthropic SDKs: Python code writes `anthropic.PermissionDeniedError`, and TypeScript code writes `Anthropic.PermissionDeniedError`.